A ferry-timetable bot crashed inside its own recovery code. The handler indexed straight into the nested error body, and one failure arrived without the keys it expected, so the real error was buried under a second one.

The bot runs on message threads, the Messages API beta (`message-threads-2026-08-12`) that stores a conversation briefly on the server, with `claude-opus-5-6`. Thread errors such as `thread_not_found` appear at `error.details.error_code`. This Python helper reads that value from an `anthropic.APIStatusError` safely:

```python
def error_code(e: anthropic.APIStatusError) -> object:
    body = e.body if isinstance(e.body, dict) else {}
    return ((body.get("error") or {}).get("details") or {}).get("error_code")
```

The `isinstance` check covers a body that isn't a dict, and each `or {}` covers a missing or empty level. When the error carries no code, the result is `None`. That matches none of the thread codes, so the caller can re-raise the original exception.